**`next_page` is always `null` when I list Claude rate limits. Am I silently missing results behind some default page size?**

You aren't. On both list endpoints of the Rate Limits API (organization and workspace), paging starts only when you ask for it. Leave out the `limit` query parameter and the response contains every remaining entry, with `next_page` set to `null`.

Sending `limit`, which ranges from 1 to 1,000, changes that. If it cuts the list short, `next_page` holds a cursor. Pass the cursor as the `page` query parameter on the following request, repeating the same filters, such as `group_type`. Keep looping on `next_page` until it comes back `null`, and your client will have every entry.